`~/.claude/settings.json` is the Claude Code settings file whose scope covers all of a user's projects. On Windows, its path is `%USERPROFILE%\.claude\settings.json`. When its `env` block sets LLM gateway variables such as `ANTHROPIC_BASE_URL` and `ANTHROPIC_AUTH_TOKEN`, that gateway address and credential apply in every project the user works on. An LLM gateway is a proxy that an organization runs between Claude Code and the model provider.